Some identities in an organization do not stand for a person. A name like `ci-deploy-bot` labels one of these: it has a name, it exists within the organization, and it is non-human. The identity itself holds no authorization, which lives instead on the federation rules that reference it. The Claude API calls this kind of identity a service account and returns it as a `ServiceAccount` object.